One physician at each site of a planned trial needs to know the treatment assignment so she can adjust medication, while her colleagues must stay unaware. The clinical project manager writing the protocol asks what has to be documented about that arrangement.

Section 6.3 of the NIH-FDA template for Phase 2 and 3 IND/IDE protocols, included with the clinical-trial-protocol skill in Anthropic's anthropics/healthcare repository, lists several items. When some investigators remain unblinded, the protocol should explain the means of shielding the other investigators. It should describe efforts to make the study intervention and the control or placebo as indistinguishable as possible. If measures are used to prevent unblinding by laboratory measurements, they need describing as well. Finally, the manager includes the team's plans to manage and report inadvertent unblinding, meaning cases where someone learns an assignment by accident.